**One more rule for Claude, with the parameters left alone**

Partway through a compacted task on `claude-haiku-5-5`, you need Claude to reply more briefly, or to work with a different set of tools. Editing `system` or `tools` could invalidate the thinking in turns retained after the compaction block, because models with preserved thinking require both to match the requests that produced it. The Claude API offers a route that touches neither parameter under the `compact-2026-09-04` beta: state the instruction or tool change at the end of the conversation by appending it to `messages`.